**Adding Claude Tag plugins when skills are turned off**

An organization that switched skills off in claude.ai can't add most plugins to a Bundle through the API. The exception covers plugins published by Anthropic for Claude Tag, which this setting doesn't block, though the other conditions for adding still apply. For any other new plugin, Update Bundle Plugins in the beta Claude Tag API (Claude Enterprise organizations only) fails with status `400` and the error `plugin_not_available`.